Eligible-traffic separation is a planning task for companies that offer zero data retention (ZDR) to their end customers. The plan has to exist before any cloud account gets linked in Anthropic's Verification Portal, whether that's an AWS account, a Google Cloud project, or an Azure subscription. Offering ZDR to end customers is also one of the cases in which you contact your Anthropic account team ahead of linking.